**`ANTHROPIC_CUSTOM_HEADERS` in the `ant` CLI**

`ANTHROPIC_CUSTOM_HEADERS` is an environment variable that adds your own HTTP headers to the Claude API requests that the `ant` CLI sends. Each header is written as `Name: value`, one per line. The variable requires the latest version of `ant`.

```bash
ANTHROPIC_CUSTOM_HEADERS="X-Team: docs
X-Environment: staging" ant models list
```

A typical use is a proxy or gateway between the CLI and the API that requires a header. Running a command with `--debug` shows the headers it sends.